Priya coordinates volunteers for a food bank. Every Monday she copies the week's chores out of her task tracker, pastes them into Claude to plan the shifts, and then returns to the tracker's tab to mark things done.

An interactive connector removes that round trip. A connector links Claude to a service such as a task tracker or analytics tool, and an interactive one also brings an app from that service into the conversation. When Priya asks for something the connector can show, such as a project, Claude displays the app, and she can click, filter, or edit in it. A task tracker's connector can display the project board, where she checks off tasks as she works. Some of what she selects takes effect in the service immediately, so she should learn which actions ask for approval before she starts.